**On Claude Platform on AWS, is there a programmatic way to check or change our Compliance API setting? Also, what is that API for?**

The Compliance API retrieves audit and activity data for your organization. On Claude Platform on AWS, its setting is exposed through the Admin API's compliance settings endpoints: get and update on `/v1/organizations/compliance_settings`. Those requests go to the AWS platform's base URL and use that platform's credentials instead of the usual Admin API ones.

If you also administer a Claude Console organization, be aware that a Console Admin API key (`sk-ant-admin...`) reaches only a portion of the Compliance API. Compare the key types before assuming that key covers the data you want.